Hannah supplies uniforms to restaurants. Her last call with a general manager felt friendly, yet the order never came. Rereading the transcript, she notices that he hesitated over resizing the whole staff and said he would "run it past Luis". Which parts of that conversation mattered most?

The standing-mode guide of the crm-autopilot skill, part of Anthropic's small-business plugin, singles out both details. Standing mode is the skill's scheduled sweep of new activity, and it has Claude extract fields from sales call transcripts. According to the guide, the objection, meaning what the customer pushed back on, is often the most useful field. It also says that anyone named who wasn't on the call is usually a decision-maker.

Claude therefore pulls the resizing worry into the objection field and Luis into the field for other people, giving Hannah a problem to answer and a name to ask about.